**How a developer's own spreadsheet reaches a Skill**

Consider a team that already has a quarterly spreadsheet and wants Anthropic's `xlsx` Agent Skill to work on it through the Claude Messages API. Skills execute through the code execution tool, so the spreadsheet has to be made available as input to that run. The team sends the file to the Files API as an upload, then mentions the uploaded file in the Messages request. The request element used for that mention is called a container upload block.